**Manual startup check with `nc` (self-hosted Claude Managed Agents on Kubernetes)**

This `nc` test reproduces the startup check that stops a sandbox pod from starting when it can connect to an address that should be blocked. Run it before an upgrade in the `closed` or `gateway` egress mode, once for every address and port checked in your mode. Use a running sandbox pod in which no session has run a command:

```bash
kubectl -n cma exec <pod-name> -c worker -- nc -z -w 3 <address> <port> && echo reachable
```

Printing `reachable` means the startup check would fail. For a blocked address, `kubectl` reports just the exit code. An error about the pod or `nc` means no test took place.